**Latest drop or a named date range**

Scheduled exports that land every day can leave months of files in one folder. Faced with such a backlog, Claude is instructed to leave the full history unread and ask which slice is wanted: only the most recent drop, or the files in a date range that is named. The option actually used is then stated. This instruction sits in the Discover step of data-consolidate, the skill in Claude for Manufacturing that joins exports and connector data into one dataset.